**`make me a /[name] skill that [steps]`**

`make me a /[name] skill that [steps]` is the prompt pattern for having Claude Code create a skill, which is a reusable form of a multi-step prompt. Fill in a command name and describe the steps in plain language:

```
> make me a /ship skill that runs the tests, runs the linter, looks at git diff, and drafts a conventional-commit message — then shows me the message without committing
```

For this request, Claude Code writes a `SKILL.md` file to `.claude/skills/ship/`.